Claude Fable 5 is good at updating skills, the reusable instructions that an agent works from, while a task is in progress. Its revisions draw on what it learns from the current task. The ability is relevant when refactoring prompts and skills for this model, because skills developed for prior models are often too prescriptive for Claude Fable 5 and can degrade the quality of its output.